Tens of thousands of users served and millions of dollars in state funding that it helped guide: these are the results claimed, counting from December 2025, for a free neighborhood development platform of the State of Maryland. The claim comes from the platform's own listing in the Claude marketplace, and the platform it describes is Maryland Community Compass.